Long reasoning can leave a user looking at a screen with no text while Claude thinks. To fill that wait, the Claude Messages API can stream brief lines describing the task Claude currently has in hand, and the application can put them on screen as a progress signal. These status lines are called thinking titles, and the feature that delivers them is in beta.